**Twelve skills for observing AI answers and search results**

Observing AI search answers and search engine results pages (SERPs) involves several separate jobs: building query panels, checking citations, measuring brand visibility, handling locale, following volatility, gathering competitor evidence, working out attribution and producing structured reports. On the Claude marketplace, these areas are covered by a single listing made up of 12 skills, each independent of the others. That listing is the Automations.app plugin called AI Search & SERP.